**Commit message: split fast mode configuration by platform**

*Summary:* stop sending `speed` to Microsoft Foundry and use a fast mode deployment there.

*Why.* Our release-notes generator runs Claude Opus 5.5 in fast mode, which serves the same model through a faster inference configuration at premium pricing. We had one request builder for every platform, and it always attached `speed="fast"`. On Foundry those requests errored. The model supports fast mode, but our deployment was `claude-opus-5-5`, and a Foundry deployment returns an error for a `speed` value it does not support. That deployment rejects `"fast"`.

*Claude API path (unchanged).* The Python SDK call keeps the argument:

```python
import anthropic

client = anthropic.Anthropic()

response = client.messages.create(
    model="claude-opus-5-5",
    max_tokens=4096,
    speed="fast",
    messages=[
        {"role": "user", "content": "Turn these merged changes into release notes"}
    ],
)

for block in response.content:
    if block.type == "text":
        print(block.text)
```

Apart from `speed="fast"`, this is a plain `messages.create` call, and the text blocks of the reply are printed in the usual way.

*Foundry path (changed).* The deployment decides the speed on Claude in Microsoft Foundry, so this path now does two things differently:

- It sends requests to a deployment of `claude-opus-5-5-fast`.
- It omits `speed` entirely.

*For whoever adds models next.* The other fast mode IDs on Foundry are `claude-fable-5-2-fast` for Claude Fable 5.2 and `claude-mythos-5-2-fast` for Claude Mythos 5.2. Both follow the same pattern, with a deployment of the `-fast` model and no `speed` field in the request.